The bacterial therapy for chronic kidney disease is the second practical example in the risk assessment skill (Skill 2) of Anthropic's bio-research plugin. It identifies one high-risk assumption: "Key uremic toxins leading to effects can be determined." That assumption is rated risk 4, on a scale running from 1 (very likely) to 5 (very unlikely), and its timeline is unknown. The skill calls this a problem because the assumption is critical to the project and has an unclear path to resolution.